**Questions and answers on entering, checking and finishing a form with `/pdf-viewer:fill-form`**

These answers cover `/pdf-viewer:fill-form`, the command in Anthropic's PDF Viewer plugin that completes fillable PDFs in a live viewer.

*Can the user type the values in before seeing the document?*
Yes, in the user-driven approach. Claude calls `display_pdf` with `elicit_form_inputs: true`. The server finds the form fields and asks the user for values before the viewer opens, after which the filled PDF appears.

*How does Claude write values in the AI-assisted approach?*
The command tells it to call `interact` with the `fill_form` action and a list in the form `fields: [{name, value}, ...]`.

*What value does a checkbox or radio button take?*
It takes `true`/`false` or the option string.

*How is the work checked?*
After filling, Claude is to call `interact` with `get_screenshot` for each filled page, show the user the result, and ask the user to confirm or edit.

*What happens when a value is wrong?*
There are two routes. The user can edit or clear any field directly in the viewer, and the command notes that dragging and editing fields there is always possible. Alternatively, the user can ask Claude to call `fill_form` once more with new values.

*Does the command sign the form as well?*
Signature fields are usually separate, according to the command's notes. The order it sets is to fill the text first and then hand off to `/pdf-viewer:sign`, the plugin's command for placing a signature or initials image on the page.